# Same class name, different habits: `BetaRunnableTool` in Java and in C#

Anthropic's Java and C# SDKs both have a type called `BetaRunnableTool`, used with the beta tool runner, the helper that executes tools as Claude calls them. In each language the type joins a tool's definition to its executable code: a lambda in Java, a `Run` delegate in C#. Go reaches the same pairing by another route, passing a handler function to `toolrunner.NewBetaToolFromJSONSchema`.

A developer arriving from Java is used to inference. There, an input class named `CalculateSum` gives the SDK everything it needs to produce the tool name `calculate_sum`, the JSON schema and the input parsing. The Java SDK additionally sets `strict: true`, so the tool uses strict tool use. Anthropic's C# pattern spells out the name and schema in the tool's `Definition` property.

The top of the C# file deserves a careful look, since its three aliases don't share a namespace:

```csharp
using System.Text.Json;
using Anthropic;
using Anthropic.Helpers.Beta;
using Anthropic.Models.Beta.Messages;
using MessageCreateParams = Anthropic.Models.Beta.Messages.MessageCreateParams;
using InputSchema = Anthropic.Models.Beta.Messages.InputSchema;
using Model = Anthropic.Models.Messages.Model;
```

The request and schema types are the beta versions. `Model`, which supplies `Model.ClaudeOpus5_6` for Claude Opus 5.6, is the non-beta type.

Given a `BetaRunnableTool` stored in `calculateSumTool`, the rest of the C# program creates a client, hands the runner a request followed by the tools, and consumes messages asynchronously:

```csharp
var client = new AnthropicClient();

var runner = client.Beta.Messages.ToolRunner(
    new MessageCreateParams
    {
        Model = Model.ClaudeOpus5_6,
        MaxTokens = 1024,
        Messages = [new BetaUserMessageParam { Content = "What's 15 + 27?" }],
    },
    [calculateSumTool]
);

await foreach (var message in runner)
{
    Console.WriteLine(message);
}
```